Dmitri, a freelance developer, is debugging a client's invoice tool. When the tool asks the Claude API for a stored file's details and gets a 400 back, his code records only the status and throws the body away, so he cannot see which problem occurred.

The request is Get File Metadata, the beta files endpoint `GET /v1/files/{file_id}` of the Claude API. Its specific error codes are delivered in the response body, in the nested field `error.details.error_code`. Dmitri should parse the body as JSON, open `error`, then `details`, then read `error_code`.

The value there can be `cmek_key_disabled`, `organization_on_hold`, `cmek_key_network_blocked` or `claude_code_key_creator_not_member`, each paired with HTTP status 400. He logs that value next to the status. His handler still covers other failures, since the endpoint can also return the API's general HTTP errors.